Imagine a Claude Enterprise group named Interns that has a role attached and a group spend limit. Once the group no longer exists, the interns are still members of their organizations, yet they no longer hold that role's permissions through the group, and the group's spend limit no longer governs them. All of these outcomes follow from a single Admin API call, `DELETE /v1/organizations/rbac_groups/{rbac_group_id}`, which the Python SDK exposes as `client.beta.organization.rbac_groups.delete`.